The `admin` organization role is what an account needs in order to change organization webhook endpoints, a Claude API beta feature. Creating, updating, or deleting an endpoint falls under it, and so does replacing a signing secret. An account with the `developer` role can only list endpoints and get them. An Admin API key can make all of these requests. Roles apply to personal keys, service account keys, and `org:admin` tokens, except tokens scoped to a workspace other than the default workspace, which can make none.